Someone who plans to use AI on a piece of work faces a set of choices: keep a part for themselves, collaborate with the AI on it, or hand it over for the AI to complete alone. They also have to work out how the tasks get distributed. Claude Academy's AI Fluency Framework Foundations course calls the skill of making these choices thoughtfully Delegation, and it places Delegation first among the core competencies of AI Fluency.